**The gap between "yes" and the click in a browser agent**

A checkout page might update after its state was last reported and before Claude's approved click lands. The SDK will not catch that, because it performs no fresh check of the page before executing. Approval in the beta browser toolset of Claude's Python and TypeScript SDKs draws on the latest state report alone. Your code supplies that report through the `_browser_state` method when working in Python, or through the `browserState` option when working in TypeScript.